**`WebFetch` and style or script content in Claude Code**

`WebFetch`, the Claude Code tool that fetches web pages, was improved in version 2.1.105 (April 13, 2026) to strip the contents of `<style>` and `<script>` elements from the pages it retrieved. As a result, CSS-heavy pages no longer exhausted the content budget before the actual text was reached.